Forcing a task into ordered steps that it doesn't naturally fit adds unnecessary complexity, Anthropic warns. The same caution applies if one agent can do the whole job effectively, or if agents must collaborate instead of handing work off. The structure does suit draft-review-polish cycles, data transformation pipelines whose stages each add specific value, tasks with inherent dependencies that prevent parallelization, and multi-stage processes built on prior outputs. Those are the cases where Anthropic's March 2026 workflow article recommends a sequential workflow.